The 3-statement-model skill in Anthropic's anthropics/financial-services repository maps common template tab names to their typical contents. IS, P&L or Income Statement holds the Income Statement. BS or Balance Sheet holds the Balance Sheet. CF, CFS or Cash Flow holds the Cash Flow Statement. Assumptions, Inputs or Drivers holds driver assumptions and inputs. Checks, Audit or Validation holds the error-checking dashboard.